**Can I count on `thinking: {"type": "disabled"}` to shut off reasoning for every Claude model in the Messages API?**

No. Thinking, the stage in which Claude reasons before answering, is on by default in the Messages API, and the disabled value switches it off only on models that accept that value. A shared request builder that sends it everywhere shouldn't assume every model takes it.

```json
{"thinking": {"type": "disabled"}}
```

The reverse case also exists. Where thinking is off by default, you turn it on by setting the `thinking` parameter, for example to `{"type": "adaptive"}`. So the parameter works in both directions: it enables thinking where the default is off, and it disables thinking where the model allows that.